**What should I expect from drill-me mode when I brief a case with the law-student plugin?**

Drill-me mode in the claude-for-legal case-brief skill starts with the holding, before anything else: "You've read this case. What's the holding? One sentence." If you can't state it, the skill has you read the case again, because it treats the brief as a memory aid and not a substitute for reading. After that it moves to the scaffold and asks you to state the facts, issue, reasoning and rule in turn. Thin or wrong statements get pushback.